**Did the bucket selection stick?**

To find out whether saving a Google Cloud Storage bucket for Enterprise Frontier Safeguards (EFS, in beta) worked, go to the Workspaces page of the Claude Console and open the workspace's side panel. You want **Case review by** to show **My organization**. The first remedy for a different reading is a repeat click on **Save** on the Data retention page, with or without edits. Real traffic waits for a conversation with your Anthropic account team when you can't save again or the reading doesn't change.